A marketplace's chief operating officer faces two pressures. Shoppers leave her app to compare products in outside assistants, and her sellers can't afford more staff to watch prices and listings.

Anthropic's Claude for commerce page makes a claim about each. On the shopper side, it says consumer agents help people find, compare, and decide inside the company's app, then check out without going to a marketplace or third-party assistant, so the company keeps its customer relationships. On the seller side, it says one merchant agent, an internal agent for store operations, covers ground that used to take a few operators. Its examples are catching price drift, keeping the catalog current, and drafting promotions, and it adds that "Sellers grow revenue, not the team." Both agents come in Anthropic's forkable commerce blueprint repository and share the same architecture, tools, and setup.